A developer at a sports coaching business wants Claude on Vertex AI to suggest what clients should eat in a day, and she would like a model of how to start. Claude Academy's course Claude with Google Cloud's Vertex AI works through this very case as its prompt engineering example. The goal is a prompt that generates a one-day meal plan for an athlete from physical characteristics and requirements.

The course's first attempt is a short question followed by one line for each input:

```
What should this person eat?

- Height: {prompt_inputs["height"]}
- Weight: {prompt_inputs["weight"]}
- Goal: {prompt_inputs["goal"]}
- Dietary restrictions: {prompt_inputs["restrictions"]}
```

The braces mark where each athlete's height, weight, goal and restrictions go. This prompt is intentionally basic and will likely produce poor results. She uses it as a baseline to evaluate and then improve.